For reading, searching and querying a Roam graph, Claude has tools such as `search`, `search_templates`, `roam_query`, `datalog_query` and `list_graphs`, together with `get_page`, `get_block`, `get_comments`, `get_backlinks` and `get_graph_guidelines`. All ten appear among the tools of the Roam Research connector, the claude.com marketplace integration that gives Claude direct access to graphs a user selects in Roam Research.